**Practice problems: extra hillclimb results pages**

Background: in the Claude API eval workflow, a hillclimb scores successive variants of an application on train cases and held-out test cases. An extra results page is a static HTML report built beyond `report.html` and stored in the flow directory, the folder holding the run's files.

**Problem 1.** A variant row lists a one-line change summary and a held-out score. What is missing?

*Answer.* The interval for the held-out score, the train score, and the guardrail and cost columns from the hillclimb status table. The table must also mark which variant is best.

**Problem 2.** The cost of one variant could not be computed, and four of its attempts errored or were truncated. How does the page report this?

*Answer.* The cost cell reads "not measured"; `$0` is never used for an unknown cost. The four attempts appear as a count next to the mean and are excluded from it.

**Problem 3.** A draft chart shows the rounds that were run, reordered by score, plus a projected next round. Is it acceptable?

*Answer.* No. A chart plots only what was tried each round and keeps the rounds in order. Removing the chart is also valid, because a chart is optional.

**Problem 4.** The app under test can read the flow directory. Should expected answers be printed beside the grades?

*Answer.* No, they are left off the page. When the app has no such access, what a case expects is shown beside its grade, within the rule that keeps held-out content from the session proposing changes.